**Hooks and `disableAllHooks` in a group's policy**

A group's policy in the Enterprise Admin Console, found under **Organization settings > People > Permission policies**, has its own Claude Code JSON. Hooks placed there add to the organization-wide hooks. Setting `disableAllHooks` to `true` in the policy switches off, for that group, the console's hooks and status line along with the developers' own hooks and status lines. Hooks and a status line from the computer's managed settings are unaffected and still run. Console hooks require Claude Code 2.1.336 or later.

```json
{
  "disableAllHooks": true
}
```